Keeping human judgment and accountability at the center of client outcomes is a design requirement for AI applications at one global investment management firm. The same applications are also subject to the firm's responsible-use standards, and ownership of every one of them rests with the business. These terms apply to each application of Claude at T. Rowe Price, as described when the firm and Anthropic announced their expanded work on September 10, 2026.